**A command that looks normal but was not run**

A command can appear clean on screen and still be rejected by Claude Code, because it holds a character that doesn't display. When Claude Code finds such a character, it leaves the command unexecuted and ends its message with `was not run`. The two invisible characters named in that message are the byte order mark, U+FEFF, and the Mongolian vowel separator, U+180E.